**Q: I've blocked reads on a directory with `denyRead` in the Claude Code sandbox, but one subfolder needs to stay readable. Possible? Separately, what stops a background command from filling my disk with output?**

Claude Code 2.1.77 has an answer for each. It added `allowRead`, a sandbox filesystem setting that re-allows read access inside regions covered by `denyRead`, so you can keep the broad block and open up just the subfolder. On disk usage, background bash tasks have been killed since 2.1.77 once their output exceeds 5GB. The purpose of that limit is to keep runaway processes from filling the disk.